**Design note: adding an advisor to a fan-out research agent**

This design uses Claude Managed Agents (beta). A coordinator agent splits research across subagents, each in its own thread, and the coordinator's primary thread also consults an advisor model mid-turn when planning and before finishing. The configuration uses the `multiagent_20261001` type with `"advisor": {"type": "enabled", "model": "claude-opus-5-6"}`.

**Thread capacity.** A session has a 25-child-thread limit. Advisor threads are exempt from it, so consultations do not take slots away from the subagents doing the research.

**Cost.** Each consultation is billed at the advisor model's rates, here those of Claude Opus 5.6. The tokens show up in two places: the advisor thread's own usage and the session's totals. A report that starts from the session totals therefore already includes advisor spend.

**Caching.** Prompt caching on the advisor side happens automatically. The advisor member has only `type` and `model`, and there is no caching setting to tune.

**Observability.** The dashboard cannot display the advisor's thinking, because it is never surfaced to clients, whichever advisor model is configured. With Claude Opus 5.6 the advice is redacted for the client too.

**Rollout caution.** Older agents that still use the `coordinator` type need care if the advisor is later turned off. A `multiagent_20261001` block with the advisor disabled must not be sent to them. Switching type overwrites the whole `multiagent` block: the `agents` list disappears, and `subagents` and `workflows` fall back to their defaults, which are on.